**`platform_agent_session_thread_archived`**

The activity type `platform_agent_session_thread_archived` appears in the Claude Compliance API activity feed, which is read with `GET /v1/compliance/activities`. An entry of this type means that a thread within an agent session was archived. Its `thread_id` string identifies the archived thread, and its `session_id` string identifies the agent session that the thread belongs to. An excerpt of such an entry follows.

```json
{
  "type": "platform_agent_session_thread_archived",
  "session_id": "session_01HX...",
  "thread_id": "thread_01HX..."
}
```